# Exercise: tightening a vague prompt for the Claude API

Start from this request, which leaves the output shape open:

```text
Summarize today's support tickets.
```

The goal is to define the format exactly, in JSON, XML or a custom template, so that each formatting element you need is there for Claude to follow.

**Step 1: write a JSON version.** Name every key and give its allowed values or its type in parentheses.

```text
Analyze this ticket and output in JSON format with keys: "priority" (low/medium/high), "symptoms" (list), and "next_steps" (list of dicts with "team" and "task").
```

If this JSON must follow a schema, switch to the structured outputs feature on a model that supports it, unless you need flexibility that a schema cannot give.

**Step 2: write an XML version.** Supply the full template, with placeholder values for Claude to fill in and `...` after each element that repeats.

```text
Structure the report like this:

<report>
    <summary>
        <metric name="tickets_opened">0</metric>
    </summary>
    <issues>
        <issue>
            <name>Issue Name</name>
            <count>0</count>
        </issue>
        ...
    </issues>
</report>
```

**Step 3: add a prefill, if the model permits.** A prefill is text that you place at the start of the `Assistant` turn. Skip this step on Claude 4.6 and later models and on Claude Mythos Preview, which do not support it. Otherwise, use the template's opening:

```xml
<report>
    <summary>
        <metric name=
```

**Check your understanding.** What comes first in the response after step 3?

**Answer.** On a model that supports prefilling, Claude picks up exactly where the prefill ends. The response therefore opens with the attribute value, `"tickets_opened">`, and the `<report>` and `<summary>` opening tags do not appear a second time.